Some visitors to a medieval-siege reenactment club's Q&A page get no answer. The developer's retry logic watches for HTTP errors and never fires, because these calls to Claude Fable 5.2 all come back as successes.

On `claude-fable-5-2`, safety classifiers may decline a request. The decline arrives as HTTP 200 with `stop_reason: "refusal"`, and by default the request simply stops there.

Refusal fallbacks, an opt-in beta, cover this case. On a policy decline the Claude API re-runs the same request on a fallback model inside the same call, so the client sends nothing twice. The developer adds the header `anthropic-beta: server-side-fallback-2026-07-01` and this body field:

```json
"fallbacks": [{"model": "claude-opus-4-8"}]
```

The fallback model can refuse too. The parameter is rejected by the Batches API and is unavailable on Amazon Bedrock, Vertex AI and Microsoft Foundry.